**Telling a Claude Code workflow which IAM role to use on Amazon Bedrock**

A GitHub Actions workflow that sends Claude Code inference to Amazon Bedrock gets short-lived AWS credentials by presenting GitHub's OpenID Connect (OIDC) token to an IAM role configured to trust it. The workflow has to know which role that is, so you note the role's ARN after creating it and store the ARN as a repository secret. For the Claude Code GitHub Action (`anthropics/claude-code-action`), that secret is named `AWS_ROLE_TO_ASSUME`, and it is the only cloud secret that the Bedrock setup calls for.